**Same tool, two calls: saying which one a result answers**

An agent in Claude Managed Agents might call one custom tool twice, so a Go client needs a way to state which call its result belongs to. The link is the ID of the `agent.custom_tool_use` event for that call, a string such as `"sevt_abc123"`. Calls whose `evaluated_permission` is `deny` are never answered, and an `ask` is confirmed before the tool runs. For a call that may be answered, the client copies the event's ID into the beta result struct's `CustomToolUseID` field.

```go
&anthropic.BetaManagedAgentsUserCustomToolResultEventParams{
    CustomToolUseID: "sevt_abc123",
    // Content holds the tool's output
}
```